**Is there anything in the Claude plugin marketplace for working with Oracle's AI Data Platform from Claude Code?**

Yes. Oracle makes a Claude Code plugin called the Oracle AI Data Platform Workbench Engineer Agent, and it is listed in the Claude plugin marketplace. It is an engineer agent for Oracle AI Data Platform (AIDP) Workbench, built from 37 skills. The listing describes it as operating the full Spark/Delta lakehouse in natural language, so you describe the work you want done on the lakehouse in ordinary words. Its one-line summary reads: "37-skill Oracle AIDP agent for Claude Code: Spark/Delta lakehouse in natural language."